**When a requested parameter does not drive the model**

An engineer might ask to vary `hole_pattern` only to find it is not a driving dimension in the model, so those variants cannot be generated. Anthropic's claude-for-manufacturing plugin does not allow the variant manifest to come back quietly with fewer rows; it must name the parameters at fault. They are listed inside `parametric_check`, in the field the contract singles out as the one that matters, `requested_not_driving`.

```yaml
parametric_check:
  ran: true
  driving_parameters: ["wall_thickness", "rib_count", "fillet_radius"]
  requested_not_driving: ["hole_pattern"]
  external_references_present: true
```